A field app for trail-maintenance crews asks Claude to plan work orders over patchy connections, with Resumable Messages turned on in the Claude API. The developer's recovery idea is to grab whatever reasoning exists so far and resend it in the next request. When a response stops mid-thought, though, `content` has no such reasoning to grab.

That is how Resumable Messages treats a `thinking` block that Claude hasn't finished. The block is left out of `content`, it carries no signature, and it can't be sent back. Rebuilding it by hand isn't a path forward.

Only the token from Resumable Messages continues the unfinished block. The recovery code should therefore keep that token and continue with it, and it shouldn't treat the absent block as a parsing bug.